**Simplest Java code to drop duplicate Managed Agents events after a reconnect?**

Use a `HashSet<String>` of event IDs. For Claude Managed Agents in the Anthropic Java SDK (beta), fill the set from the session's history, then let `add` do the check in the live loop. It returns false when the ID is already present, so one line both tests and records.

```java
try (var stream = client.beta().sessions().events().streamStreaming(session.id())) {
    var seenEventIds = new HashSet<String>();
    for (var past : client.beta().sessions().events().list(session.id()).autoPager()) {
        Optional<Map<String, JsonValue>> obj = past._json().orElseThrow().asObject();
        seenEventIds.add(obj.orElseThrow().get("id").asStringOrThrow());
    }
    for (var event : stream) {
        Optional<Map<String, JsonValue>> obj = event._json().orElseThrow().asObject();
        if (!seenEventIds.add(obj.orElseThrow().get("id").asStringOrThrow())) continue;
        // handle the new event
    }
}
```

`JsonValue` is `com.anthropic.core.JsonValue`, and looping over `stream` directly requires SDK 3.3.0 or later.